After Anthropic reactivates a Claude for Government organization, the security, finance, or reporting tools that read its data need newly created admin API keys. The keys that they used before no longer work, and requests made with a revoked key return a 401 error. The cause is the earlier deactivation, which revokes every key that the organization had.